When building the input for a Message Batch that uses a beta feature in the Claude Java SDK, there is no need to look for a params class whose name starts with `Beta`. A Message Batch is a group of Messages API requests processed asynchronously, and its beta params classes are named just like the standard ones: `BatchCreateParams` and `BatchResultsParams`. What marks them as beta is the package they live in, `com.anthropic.models.beta.messages.batches`.

```java
import com.anthropic.models.beta.messages.batches.BatchCreateParams;
```